A warehouse manager has proposed a simpler way to handle customer returns, and his director replies with one question: how will anyone know that it worked? He needs a short list of things to measure. The process-optimization skill in Anthropic's Operations plugin, found in the GitHub repository anthropics/knowledge-work-plugins, ends its four-step analysis framework with a step called "Measure Impact". It judges a process improvement by four metrics:

- Time saved per cycle
- Error rate reduction
- Cost savings
- Employee satisfaction improvement

For the returns process, one cycle is one return handled from start to finish, so the first metric is the time saved on each return. The other three cover fewer errors, lower cost and better satisfaction among the staff who do the work. Estimated impact also appears in the before/after comparison that the skill tells Claude to produce.